Spotting trends across programs and benchmarking against public industry data takes a portfolio-level view, which R&D leaders and executives require. Program leads have a related need: reports generated automatically that set Benchling study results beside external context or public data, showing progress and next steps. Claude serves both roles through the Benchling integration, its connector to Benchling R&D platform data.